# Worked Example: Styling the Header of a Market-Size Table

Suppose a slide needs a table with four columns: Source, 2024 Size, CAGR and 2030 Projection. The PowerPoint XML Reference of the Pitch Agent's pitch-deck skill (anthropics/financial-services) sets rules that shape each stage of the work.

**Make a backup copy first.** The reference says never to edit the original file directly. PowerPoint XML depends on relationship files and content types, invalid XML or a missing relationship can corrupt the entire file, and shape IDs must be unique across each slide.

**Create the table with python-pptx.** The library manages cell structure and relationships automatically, which is why new tables are assigned to it, as are text boxes, images, most shapes and any operation it has an API for.

**Verify the result.** This check is required after any table is created, and here it should report 4 columns:

```python
for shape in slide.shapes:
    if shape.has_table:
        print(f"✓ Found table: {len(shape.table.rows)} rows, {len(shape.table.columns)} columns")
```

**Fine-tune the header cells.** Adjusting cell formatting after python-pptx has built the table is one of three permitted uses of direct XML. The other two are changing properties of existing elements that the library doesn't expose and adjusting specific shape properties missing from its API. If python-pptx can make the change, direct XML stays off limits. The header pattern looks like this:

```xml
<a:tc>
  <a:txBody>
    <a:bodyPr/>
    <a:lstStyle/>
    <a:p>
      <a:pPr algn="l"/>
      <a:r>
        <a:rPr lang="en-US" sz="1000" b="1">
          <a:solidFill>
            <a:srgbClr val="FFFFFF"/>
          </a:solidFill>
        </a:rPr>
        <a:t>Source</a:t>
      </a:r>
    </a:p>
  </a:txBody>
  <a:tcPr>
    <a:solidFill>
      <a:srgbClr val="E67E22"/>
    </a:solidFill>
  </a:tcPr>
</a:tc>
```

Bold comes from `b="1"`, the fill inside `<a:rPr>` turns the text white, and the fill inside `<a:tcPr>` sets the background. The orange `E67E22` is a placeholder for a brand color.